Oskar's Model Context Protocol (MCP) client answers servers' model requests through the Anthropic API and copies the reason the model stopped straight into its reply. A server waiting for `"toolUse"` receives `"tool_use"` and never runs its tool.

The two vocabularies differ. Proposal SEP-1577 (created 2025-09-30) listed the Anthropic API's `stop_reason` values as `"end_turn" | "max_tokens" | "stop_sequence" | "tool_use" | "pause_turn" | "refusal"`. For MCP sampling (`sampling/createMessage`), it defined camelCase names plus an open string:

```typescript
stopReason?: "endTurn" | "stopSequence" | "toolUse" | "maxToken" | string
```

Oskar translates the values instead of copying them, noting the singular `"maxToken"` beside Anthropic's `"max_tokens"`. The explicit MCP names include nothing for `"pause_turn"` or `"refusal"`, though the type accepts other strings. SEP-1577 is a historical record with Final status, so he confirms the names in the current specification.